# Worked example: diagnosing a misread dashboard screenshot with Claude Opus 5.6

A developer sends a dashboard screenshot to Claude Opus 5.6 (`claude-opus-5-6`) through the Messages API, asking for a revenue figure and the pixel location of an export button. The figure is wrong, and the point misses the button. The recommended order for a wrong interpretation is to check the image, then work on the prompt, then report the problem.

**Step 1: inspect the image as sent.** It should be clear, high-quality and correctly oriented. The developer opens the actual file from the request and finds smeared digits: one tool had saved the screenshot as a JPEG, and the upload code compressed it again. Lossy formats such as JPEG or lossy WebP can cut latency by making requests smaller, but their artifacts can degrade results, and repeated passes make this worse. The second pass is removed.

A teammate proposes cropping tightly around the number. Legible text of adequate size matters, but that crop would remove the column heading that identifies the figure. Key context should not be sacrificed solely for bigger text, so the heading stays.

**Step 2: line up the coordinates.** The original was 3840x2160 px, which this model downsizes to 2576x1449 px. Returned coordinates are absolute pixels in that processed image. The developer pre-resizes before sending; rescaling the returned point would also work. Because localization is approximate, the point is still verified before use.

**Step 3: revise the prompt.** The question now names the column and row to read.

**Step 4: report what persists.** A remaining error can be flagged with thumbs up/down in claude.ai or raised with the support team.